**Effort levels in Claude Code**

Claude Code offers two controls over how much Claude reasons before it responds: the effort level and the extended thinking settings. The effort level governs adaptive reasoning, in which the model judges, step by step and according to how complex the task is, whether to think and for how long.

Which levels exist depends on the model:

| Model | Supported levels |
| :- | :- |
| Fable models | `low`, `medium`, `high`, `xhigh`, `max` |
| Opus 4.7 and later, Sonnet 5 and later, Haiku 5.5 | `low`, `medium`, `high`, `xhigh`, `max` |
| Opus 4.6, Sonnet 4.6 | `low`, `medium`, `high`, `max` |

Any model missing from this table has no effort support. Opus 4.6 and Sonnet 4.6 lack only `xhigh`.

Asking for a level that the active model doesn't have makes Claude Code drop to the highest supported level at or below the request. A session on Opus 4.6 that is set to `xhigh` therefore runs at `high`; it does not move up to `max`. An organization, or a person's own settings, can also cap the levels that a model offers.

When nothing else sets the level, the model's default applies. Fable 5.2, Opus 5.5 and later, Sonnet 5.5 and later, and Haiku 5.5 default to `medium`. Opus 4.7 defaults to `xhigh`. The remaining models in the table, Opus 4.6 and Sonnet 4.6 among them, default to `high`. One exception exists for organizations: if an organization sets a default effort level for its organization default model, that level becomes the default whenever you run that model.